Someone who would rather not export proxy, CA, or client certificate variables in a shell can store them in a settings file instead. Claude Code lets these enterprise network variables be defined in `settings.json`. Cloud and Desktop sessions are the exception to keep in mind, because limits apply there to network variables that are configured this way.